The Research Report Writer plugin, listed in the Claude marketplace on claude.com, includes two components. One is a connector named Pagespool for MarkItDown, which connects to api.pagespool.com. The other is research-report, described as answering a research question with figures and quotes taken from the text of the sources. Both appear under "What's included" on the plugin's listing.